# Step by step: pulling data and handling failures in growth-pulse

Growth-pulse, a skill in Anthropic's Small Business plugin, gives Claude these instructions for gathering the data behind its growth brief, known as the pulse.

1. **Send the calls together.** The parallel-pull rule puts every connector call in one batch, since a pulse routinely touches five or six systems.
2. **Confirm the TikTok Ads account before reading its report.** `advertiser_info_get` comes first. `report_integrated_get` follows at campaign level, covering the last 7 days and the prior 7, for spend, impressions, clicks, results and cost per result. The `ad-manager` skill describes the same reads and traps and is to be read before the first call.
3. **Request a CSV export for Google Ads.** Its connector belongs to `ad-manager` and is not wired into growth-pulse.
4. **Gather sentiment.** The inputs are recent Google, Yelp and industry-site reviews found by web research; PayPal and Stripe dispute and chargeback counts and reasons; complaints, cancellation requests and refund asks in Gmail or Microsoft 365; and HubSpot ticket volume and themes if support runs through the CRM. The skill calls sentiment its leading indicator because it moves before revenue does.
5. **Diagnose any Mailchimp login or authorization error.** Claude checks whether the error came from the plugin's own registration (`small-business:intuit-mailchimp`) while the owner's Mailchimp entry is live. A working owner entry is used without any mention of reconnecting. Otherwise the appendix says that the connection needs re-authorizing in Connectors, and the pulse proceeds without the email views.
6. **List failures once, in the appendix.** A connector error never appears in the middle of the brief.